`rubric` is a required field of the `user.define_outcome` event in Claude Managed Agents (beta). It is Markdown with explicit, independently gradeable criteria. The field accepts two shapes, shown here as Python dicts:

```python
{"type": "text", "content": RUBRIC_MD}
{"type": "file", "file_id": rubric.id}
```

The first holds the Markdown inline. The second points to an uploaded file, here `rubric`. Uploading once with `client.files.upload(...)` lets you reuse the rubric across sessions.